**With Gateway-managed Claude Code on, Interactive sign-in, and no identity provider, do our console settings still hold after developers log in?**

No. In that Enterprise Admin Console setup, a provider that the developer or the computer set stays in use until the developer runs `/login` in Claude Code. From then on, the terminal session follows the gateway's own settings, and none of your console settings apply.

Computers whose managed settings list your organization in `forceLoginOrgUUID` are an exception in this setup. Claude Code doesn't sign in to the gateway on them, and it refuses prompts unless the developer or the computer set a provider or `ANTHROPIC_BASE_URL`. All of this depends on having no identity provider. With one, the **Gateway-managed Claude Code** switch changes nothing in a terminal.